**Remove from your team** and **Remove from your organization** are examples of the label on the option that removes the Microsoft 365 connector for everyone in a Claude Team or Enterprise organization. To find it, go to **Organization settings > Connectors** and open the menu in the **Microsoft 365** row. Select the option and confirm. The connector can be restored later by adding it again, after which the tool limits should be checked.